An organization's managed settings for Claude Code are split across three groups of endpoints below `/v1/organizations/claude_code/managed_settings/`: the configuration, the settings of individual RBAC (role-based access control) groups, and the RBAC group default. The Anthropic Rust SDK mirrors that split with `configuration()`, `rbac_groups()` and `rbac_group_default()`. Each one is reached from the beta accessor `client.beta().organization().claude_code().managed_settings()`.

```rust
// params: RbacGroupListParams
client
    .beta()
    .organization()
    .claude_code()
    .managed_settings()
    .rbac_groups()
    .list(params)
    .await
```